**Q: I keep tweaking prompts and eyeballing the results. Does the Claude course for Google Cloud show a systematic way to test them?**

Yes, the "Prompt evaluation" module of the Claude Academy course "Claude on Google Cloud" is devoted to that. After an introductory lesson, it presents a typical eval workflow (an eval being an evaluation of a prompt), then has lessons on generating test datasets and running the eval. Two lessons address grading: one on model-based grading and one on code-based grading. It is the second module of this course on using Claude through Vertex AI, and it finishes with the "Quiz on prompt evaluation".